**Q: Does a per-PR eval really catch anything? I'd love a concrete example of a prompt edit it stopped.**

Claude Academy recorded one in August 2026 with Meridian, a fictional consultancy whose prompt extracts a project report's top risk, among other fields. A pull request titled "Simplify extraction prompt" dropped two rules: return null when a report gives no top risk, and quote the line the risk comes from before answering.

The smoke eval, 10 cases run on Claude Haiku 4.5, scored 80%, below the 88% threshold. In two reports with no risk section, cases r041 and r042, Haiku 4.5 named a risk anyway instead of returning null. Because the eval was a required check, the merge stayed blocked until the prompt was fixed, so no customer saw the broken prompt.